Who the participant is, which role they hold, which SDK Key applies, and when the token was issued and expires are all carried in the token that a site's server creates for a Zoom collaborative browsing session. The user is identified by `user_id` and `user_name`, the role by `role_type`, and the timing by `iat` and `exp`. The SDK Key goes in `app_key`:

```javascript
app_key: SDK_KEY,
```

These six fields make up the JSON Web Token payload in the Zoom Cobrowse SDK example from the Zoom plugin's get-started guide.